**Writing an Ansible role for our worker hosts. How many memory folders does it have to lay down?**

*We run Claude Managed Agents in self-hosted sandboxes and will attach four memory stores per session, so I planned four directories plus a parent.*

Your role should create one directory: the parent, `/mnt/memory`. It has to exist before the worker starts, and the user that the worker runs as must be able to write to it. Drop the other four from your plan. The directories under `/mnt/memory`, one for each store, are the worker's job, and creating them by hand makes it fail the work item. The number of stores per session has no effect on host preparation. Memory stores in self-hosted sandboxes are in beta on the Claude API.